Four weeks in, files under `review-summaries/` start expiring from the bucket of a Claude-based screenwriting feedback tool, while `review-cases/` stays full. The developer had assumed that all review files share one lifetime.

Two lifecycle rules overlap in the Terraform file for a customer-held Amazon S3 bucket under Enterprise Frontier Safeguards (EFS). `anthropic-efs-review-expiry` matches the prefix `review-` and applies `review_expiry_days` (default 2555) to current and noncurrent versions alike. `anthropic-efs-review-summaries-expiry` matches `review-summaries/` and uses `transcripts_expiry_days` (default 28) with 3 noncurrent days, exactly as `anthropic-efs-transcripts-expiry` does for `transcripts/`. A summary expires at the shorter limit, which is 28 days under the defaults.

`transcripts_expiry_days` changes only if Anthropic supplies another number, and 28 is its maximum. `review_expiry_days` can be set with `-var "review_expiry_days=<days>"`, at least 8 days longer than the time to respond to a case. A new number also applies to files already in the bucket.